`$ARGUMENTS`, `$1`, `@path` and the `!` backtick are the special syntax available in a legacy Cowork plugin command, as Anthropic's create-cowork-plugin skill describes them. `$ARGUMENTS` captures all arguments as a single string, while `$1`, `$2` and `$3` capture positional arguments. `@path` includes a file's contents in the command context, so `@$1` includes the file named by the first argument. The `!` backtick form executes bash inline for dynamic context:

```
!`git diff --name-only`
```